Two kinds of data sit in memory while a Claude prompt prefix is cached: key-value (KV) cache representations and cryptographic hashes. They remain for the duration of the cache's time to live (TTL), and deletion follows promptly once it has expired. The prompts themselves and the outputs that Claude generates are not stored. This is how prompt caching handles data under zero data retention, an eligibility that carries restrictions for Covered Models.